Logs that say nothing about a failed request in a Claude Enterprise MCP tunnel direct you to the organization, the certificate, and the route, which are checked under "Adding the connector fails, or no tools appear". The procedure that leads there starts with the last 15 minutes of the tunnel client's and proxy's logs. It examines, in sequence, the client's connection to Anthropic, the Anthropic-to-proxy TLS handshake, and how the proxy routed to your MCP server. These are the three points of failure.